**Cents, as a string, at list prices**

Twelve dollars is written `"1200"` when you cap a Claude Managed Agents (beta) session, and `"12"` would mean twelve cents. The cap counts spend at public list prices and is not an exact ceiling: in-progress requests can finish and their tool calls still execute, which can carry spend past it. You supply this whole number of US cents at session creation in the budget's `max_list_cost.amount` field, named `MaxListCost.Amount` in C# and Go and `maxListCost.amount` in Java and PHP.